Mapping an Azure managed identity to an Anthropic service account for Claude API calls takes an issuer ID (`fdis_...`), a service account ID (`svac_...`), a workspace ID (`wrkspc_...`) and the claims from a v2.0 Microsoft Entra token: the audience app registration's client ID, the identity's object ID and the tenant ID.

```json
{"name": "azure-inference-worker", "issuer_id": "fdis_...", "match": {"audience": "<APP_ID>", "claims": {"oid": "<object ID>", "tid": "<TENANT_ID>"}}, "target": {"type": "service_account", "service_account_id": "svac_..."}, "workspace_id": "wrkspc_...", "oauth_scope": "workspace:developer", "token_lifetime_seconds": 600}
```

Combined with an OAuth scope and an access token lifetime, those values form the federation rule.